Several clients of a small expense-software vendor have asked for the same thing: push department codes from the vendor's product onto their claude.ai projects, so that Claude spend lands in the right budget line. The vendor's developer needs to know which clients this can serve.

The fit is the Admin API for project tags. A project tag is a label on a claude.ai project, made of a tag key such as `cost_code` and a value such as `CC-4410`, and the API lets an organization's own systems set it. Two conditions limit the rollout. The API is in beta, under the beta header `ce-project-tags-2026-10-09`, and only eligible Claude Enterprise organizations can use it. A client with a Claude Console organization is outside that group and breaks down cost by workspace with the Usage and Cost Analytics API instead.